**The help widget that wrote a history essay**

Reviewing logs, a developer at a fitness subscription company notices that a customer asked the Claude-powered help widget for an essay on ancient Rome, and the widget wrote it. The company had considered the widget a narrow tool for billing and account questions.

That log entry matters for classification. Claude Platform treats offerings as promptable or non-promptable according to what end customers can do. A support assistant is non-promptable if it answers only from the developer's help content and declines everything else. It is promptable if end customers can also have it write code or an essay. As it stands, the widget is promptable. To make it non-promptable, the developer needs it to answer only from the company's help content and to decline every other request, essays and code included.